**Checking an organization's IP allowlist and its enforcement**

An organization that wants to see which IP ranges are on its allowlist, and to learn whether that list is being enforced, can get both answers from one request to the Claude API. The request goes to a beta endpoint under `/v1/organizations`:

```
GET /v1/organizations/ip_allowlist
```

The Claude API reference names this operation Get IP Allowlist.